An instructor who teaches an evening course in web development is preparing a handout on adding reference material to Claude. Before recommending an add-on for web documentation to his students, he wants to write down exactly which tools it brings, so that they will recognize the names.

For the MDN Claude Connector, the official MDN connector in the Claude marketplace, the list is short. Its listing names three tools:

- `get-compat`
- `get-doc`
- `search`

The listing describes the connector as a whole as offering up-to-date search and retrieval of MDN's web platform documentation and Browser Compatibility Data, and summarizes it as "Search & retrieval of MDN docs & browser compat data". The instructor can copy the three tool names as written, with that summary, and direct students to the "Add to Claude" link on the MDN listing.